The instrument-data-to-allotrope skill in Anthropic's Bio-Research plugin covers qPCR/PCR with four native parsers from the allotropy library. Applied Biosystems QuantStudio has the Vendor enum value `APPBIO_QUANTSTUDIO` and the file type .xlsx. Applied Biosystems QuantStudio Design & Analysis has a separate value, `APPBIO_QUANTSTUDIO_DESIGNANALYSIS`, for .xlsx and .csv. Bio-Rad CFX Maestro is `BIORAD_CFX_MAESTRO`, for .csv and .xlsx, and Roche LightCycler is `ROCHE_LIGHTCYCLER`, for .txt.